**Nested print orders that prose struggles to describe**

A print shop's ordering assistant on `claude-opus-5-6` submits jobs containing a nested paper object and a size written like `210x297`. The developer has written a thorough explanation of the function, yet the shape of a complete order is still hard to convey in sentences.

Clear descriptions remain the priority in a Claude API tool definition, so that text stays. For tools with complex inputs, nested objects or format-sensitive parameters, the optional `input_examples` field adds schema-validated examples. It is an array of example input objects, and each one must be valid according to the tool's `input_schema`.

```json
{
  "name": "submit_print_job",
  "description": "Submits one print job. Use it after the customer confirms paper and quantity. Size is width x height in millimetres. It does not return a price.",
  "input_schema": {
    "type": "object",
    "properties": {
      "copies": {"type": "string"},
      "paper": {
        "type": "object",
        "properties": {"size": {"type": "string"}, "finish": {"type": "string"}}
      }
    },
    "required": ["copies", "paper"]
  },
  "input_examples": [{"copies": "50", "paper": {"size": "210x297", "finish": "matte"}}]
}
```